Kofi joined a logistics company last week and inherited a large codebase built around a messaging protocol he has never seen. Reading files from top to bottom is not making it stick.

Claude Code works as a learning tool, and the Claude Code team suggests three techniques that fit his situation:

- **Visual HTML presentations.** He can have Claude generate one that explains unfamiliar code, such as the dispatch module.
- **ASCII diagrams.** He can ask for text-drawn diagrams of new protocols and codebases, for example: "Draw an ASCII diagram of this protocol's message flow."
- **A spaced-repetition skill.** He builds a skill in which he explains his understanding and Claude asks follow-up questions to fill the gaps.

For the third technique, a custom skill is a `SKILL.md` file added under `.claude/skills/<name>/`.